**tres-rollup-rules versus tres-rollup-review**

tres-rollup-rules, a skill in the TRES Finance plugin for Claude Code, does not handle every question about rollup rules (rules that consolidate repetitive sub-transactions into one entry per interval). It hands three kinds of work to a separate skill, tres-rollup-review: computing the exact impact of a single rule that is already specified, reviewing rules that have been submitted or are pending, and answering requests such as "review this specific rule" or "what would this rule match".